**Annotated listing: a command-line script that makes one attempt and reports a timeout**

The script below calls the Claude API with the Anthropic Python SDK. Its author wants each run to send a single request and to say so plainly when time runs out. Numbered comments point to the notes.

```python
import anthropic  # (1)

client = anthropic.Anthropic(  # (2)
    timeout=anthropic.Timeout(60.0, read=5.0, write=10.0, connect=2.0),  # (3)
    max_retries=0,  # (4)
)

try:
    client.messages.create(
        model="claude-opus-5-6",
        max_tokens=1024,
        messages=[{"role": "user", "content": "Hello"}],
    )
except anthropic.APITimeoutError:  # (5)
    print("No answer within the time limit")
```

**(1)** The import works once `pip install anthropic` has been run.

**(2)** A sequential script suits the synchronous client. The same import also exposes `anthropic.AsyncAnthropic()` for asynchronous programs.

**(3)** A plain float would give one limit in seconds. `anthropic.Timeout` lets reading, writing and connecting each have their own value, here 5.0, 10.0 and 2.0. In `anthropic` 1.0 and later this class is `httpx2.Timeout`. Substituting `httpx.Timeout` from the `httpx` package leads to a rejection or to a failure when the request is made.

**(4)** Zero switches automatic retries off completely. Without this line the SDK would use its default of 2. The value is set on the client here, and `with_options()` can set it for one call instead.

**(5)** `anthropic.APITimeoutError` is the exception for a request that outlasts its timeout. Notes (4) and (5) are linked, since the SDK retries timed-out requests as `max_retries` allows. With the value at 0, the first timeout is not retried and reaches this handler.